Moving from reported to adjusted figures calls for different treatment of different items. Three are add-backs: acquisition-related costs (with amounts specified), stock-based compensation (per industry standard) and restructuring charges (only if truly non-recurring). Asset sales or impairments come out of operating results, related party items are normalized to market rates, and legal settlements or litigation costs need their recurrence risk evaluated. These six common adjustments appear in Step 2.3 of datapack-builder, an investment-banking plugin skill in anthropics/financial-services.